An engineering lead at a telehealth startup is building a service that summarizes visit notes, and she wants it to call Claude Fable 5 while staying within the company's Business Associate Agreement (BAA) with Anthropic. The right setup is a HIPAA-ready API organization. Claude Fable 5 is a Covered Model, which requires 30-day data retention, and a HIPAA-ready API organization operates with standard retention, so her application can reach the model in a configuration that the BAA covers. If the startup doesn't have such an organization yet, she contacts its Anthropic account team to set one up. One limit matters for her engineers: Claude Code isn't an Eligible Service, meaning a configuration covered under the BAA, on a HIPAA-ready API organization. The coverage that applies to her API workload doesn't extend to running Claude Code there.